**Design note: storing null dimension values from the usage endpoint**

Our importer loads rows from `GET /v1/organizations/analytics/usage`, the Claude API's beta endpoint for token usage by dimension, using a key with the `read:analytics` scope. (Organizations with HIPAA readiness enabled can't call it.) Every dimension column in our table allows null, because a field in a row's `group` object can be null even when the request grouped by it.

| Column | Populated value | Null on a grouped row |
|---|---|---|
| `context_window` | Pricing tier, `0-200k` or `200k-1M` | Rows with no tier, such as code execution |
| `inference_geo` | Inference region, `global` or `us` | Region not set; the filter `inference_geos[]=not_available` matches these rows |
| `model` | A name such as `claude-opus-5-5`, in the form `models[]` accepts | Usage not tied to a specific model, such as code execution or some flat fees |
| `agent_id` | Claude Managed Agents agent whose session incurred the usage | Usage outside a managed session |
| `environment_id` | Environment the session ran in | Usage outside a managed session |
| `deployment_id` | Deployment that started the session | Usage outside a managed session, or a session no deployment started |

A null `deployment_id` therefore doesn't prove that the usage came from outside Claude Managed Agents.

The Claude Enterprise-only `claude_project_id` column, which stores claude.ai Project IDs, has four null causes. The usage ran outside a Project, the product doesn't record a Project, the usage predates the capture of Project IDs (true of most such usage), or no Project was assigned when it ran (true of some such usage). Reports shouldn't label these rows "outside a Project".

The importer also saves each request's `group_by[]` list, since a dimension that wasn't requested is left unpopulated too.